Editors at a sheet-music publisher want a countdown showing how long a catalog cleanup has left before it gets cut off. The developer searches the incoming events for a deadline and finds none.

The cleanup is a workflow run in Claude Managed Agents: one background execution of a program the agent wrote to run many agents (dynamic workflows, beta, header `managed-agents-2026-04-01`). A run's lifetime is 24 hours by default, or the lifetime the agent sets. No event says what lifetime the agent set, so the event stream alone can't supply a dependable countdown, and assuming 24 hours is wrong whenever the agent chose another value.

The developer shows elapsed time instead and handles the ending explicitly. A run that reaches its lifetime ends with `timeout_error`. Pausing doesn't stop the clock, so a paused run can end that way too.